**Q: When did computer use land in the Anthropic Python SDK, and did Bedrock and Vertex users get anything in that release?**

Version 0.37.0 of the Anthropic Python SDK, released on 2024-10-22, added computer use as a beta identified as `computer-use-2024-10-22`, a name that carries the same date as the release. It also added a new model. Users of both cloud platforms got a change too: 0.37.0 added the messages beta to the Bedrock client and to the Vertex client. An application that needs beta messages through either of those clients, or that references the `computer-use-2024-10-22` beta, needs 0.37.0 or a later version.